**Clean state, screenshots and a final report in Claude's UI tests**

Each test should start from a clean state, so Claude refreshes the page between tests. Visual behavior has to be checked, which Claude does with screenshots. The run begins with Claude opening a browser and going to the application, continues through every test case one step at a time, and ends with detailed pass or fail records plus a summary report of actionable findings. This is how Claude handles a testing task with computer use, its desktop-control feature.